Product descriptions generated for an online furniture store keep ending mid-sentence, and the developer suspects a network problem even though no request fails.

The Claude Messages API response shows the cause. Its `stop_reason` field says why Claude stopped generating, and the value `max_tokens` means the output reached the `max_tokens` limit set in the request and was cut off. This Python SDK example uses a very small limit:

```python
client = anthropic.Anthropic()
response = client.messages.create(
    model="claude-opus-5-6",
    max_tokens=10,
    messages=[{"role": "user", "content": "Describe an oak dining table"}],
)

if response.stop_reason == "max_tokens":
    print("Response was cut off at token limit")
```

There are two remedies: raise `max_tokens`, or continue the response with another request. A request that enables Resumable Messages, a beta feature in which one turn can span several requests, follows that feature's handling of `max_tokens` instead of these steps.